Rippit, a Claude marketplace plugin for analyzing large datasets, is used with Claude by sales, marketing, product and CX (customer experience) teams, according to its listing. The listing names five things these teams do with it: catch risk early, identify product bugs impacting key customers, influence roadmap decisions, track competitor moves and understand what customers are saying in their own words.